# How to Start a Spec with /write-spec

This how-to covers the opening of a session with write-spec, the skill in the product-management plugin of Anthropic's anthropics/knowledge-work-plugins repository that drafts a feature spec or product requirements document (PRD).

**Invoke the skill.** The usage is `/write-spec $ARGUMENTS`, and the hint for the argument reads "<feature or problem statement>". For example:

```
/write-spec SSO support
```

**Bring a starting point.** A polished brief is not required, because the skill accepts four kinds of input:

- A feature name, such as "SSO support"
- A problem statement, such as "Enterprise customers keep asking for centralized auth"
- A user request, such as "Users want to export their data as CSV"
- A vague idea, such as "We should do something about onboarding drop-off"

**Answer the context questions.** The skill directs Claude to ask about five topics: the user problem and who experiences it, the target users, the success metrics, the constraints (technical, timeline, regulatory and dependencies), and prior art, meaning earlier attempts or existing solutions. Claude is told to be conversational, to put the most important questions first and fill gaps along the way, and not to dump every question at once.

**Let connected tools add material.** The skill refers to tools by placeholder names. A connected ~~project tracker is searched for related tickets, epics or features, existing requirements or acceptance criteria, and dependencies. A connected ~~knowledge base is searched for research documents, prior specs, design docs, user research findings, meeting notes and decision records. A connected ~~design tool supplies mockups, wireframes, design explorations and design system components. When these tools are absent, Claude is instructed to rely entirely on what you provide and not to ask you to connect them.